**Free API credits for researchers**

Researchers can receive API credits at no cost through a program run by Anthropic. A university lab that used Claude to help choose genes for a primary cilia screen, described in Claude Academy's beta course AI Fluency for Scientists, is featured by way of it. The name of the program is AI for Science.